Writing a token provider in Python, the function that hands the Anthropic SDK an Idira Secure Workload Access (SWA) JWT-SVID for Workload Identity Federation with the Claude API, takes two pieces. One is a connection to the SWA Agent socket at `SPIFFE_ENDPOINT_SOCKET`. The other is a request for a token whose audience is `https://api.anthropic.com`, passed as a set of strings. After `pip install spiffe`, both come from the `JwtSource` class.

```python
from spiffe import JwtSource

AUDIENCE = "https://api.anthropic.com"
jwt_source = JwtSource()  # connects to SPIFFE_ENDPOINT_SOCKET


def fetch_jwt_svid() -> str:
    svid = jwt_source.fetch_svid(audience={AUDIENCE})
    return svid.token
```